Olivia started as a commercial lawyer and now handles employment matters too, yet the tools suggested to her still concern only contracts. The cold-start-interview skill of the legal-builder-hub plugin, in Anthropic's anthropics/claude-for-legal repository, says that if recommendations feel off, the profile is usually the fix. The practice profile is the saved description of the user's practice, and Olivia can add a second practice type to hers.

The skill names three settings as the ones most commonly tweaked later. One is the watched registries of community skills, where sources are added or dropped. Another is the update preference, notify vs. manual. The third is the scope of the practice profile, such as adding an industry or a second practice type as work shifts. Olivia can edit `~/.claude/plugins/config/claude-for-legal/legal-builder-hub/CLAUDE.md` directly or run `/legal-builder-hub:cold-start-interview --redo`.